The `encryption` check appears in `error.details.failed_checks` when a Google Cloud Storage bucket's default key differs from the one it had at activation. In Enterprise Frontier Safeguards (beta), the setup file sets the default key of a customer-owned storage bucket, so don't change it. Anthropic runs this comparison every time you attach the bucket to a workspace. A mismatch makes the Admin API attach request return a 400 error with `error.details.error_code` set to `storage_verification_failed`.